At a game studio, the engineer who builds the code-review tooling wants to read the files inside each plugin the team publishes. So far she has messaged plugin authors and asked for copies. The Plugins API for Claude Enterprise organizations can hand over the files directly. A request to `GET /v1/organizations/plugins/{plugin_id}/versions/{version}/content` downloads one version's files as the stored `.zip` archive, and the response carries `Content-Type: application/zip`. A plugin version is an immutable snapshot of the files from one upload, so the archive shows her what that upload contained. She authenticates with an Enterprise Admin API key, and the endpoint requires the `read:plugins` scope. The `{version}` segment must be a version ID. Claude Platform (Claude Console) organizations do not have this API.